**Is the beta header mandatory for plugin marketplace updates?**

*I thought calls to update a plugin marketplace would be rejected unless they had a beta header. Do I have to keep sending it?*

It's optional. The Plugins API's Update Plugin Marketplace endpoint (`POST /v1/organizations/plugin_marketplaces/{marketplace_id}`) accepts the header `anthropic-beta: ce-plugins-2026-09-01` but doesn't require it. There is one condition if you drop it: the request must then include the `anthropic-version` header. For instance, a curl request without the beta header can pass:

```bash
-H 'anthropic-version: 2026-10-21'
```

Existing scripts that send the beta header can go on sending it. Either way, the endpoint serves Claude Enterprise organizations only, not those with HIPAA readiness enabled, and takes an Admin API key with the `write:plugins` scope.